**Testing Versus Delivery in the Mailtrap Plugin for Claude**

Mailtrap.io, as its Claude marketplace listing presents it, is a comprehensive email platform meant to help developers and teams test, debug and deliver emails safely. The listing says it supplies both a sandbox for email testing and a service for email delivery. The tools of the Mailtrap MCP (Model Context Protocol) server reflect that split, and comparing them shows which names belong to which purpose.

**Messages in the sandbox.** Three tools deal with sandbox email messages. The tool `send-sandbox-email` sends one, `get-sandbox-messages` gets the messages, and `show-sandbox-email-message` shows a message. Each of the three carries the word "sandbox" in its name, which separates `send-sandbox-email` from the plain `send-email` tool.

**Statistics and logs.** Another three tools cover sending statistics and email logs: `get-sending-stats`, `list-email-logs` and `get-email-log-message`. One concerns statistics, and the other two concern logs.

**Sending domains.** Four tools work with sending domains: `list-sending-domains`, `get-sending-domain`, `create-sending-domain` and `delete-sending-domain`. None of these names mentions the sandbox.

The groups share a naming pattern in which one tool covers several items and another covers a single item. For sandbox messages the pair is `get-sandbox-messages` and `show-sandbox-email-message`. For logs it is `list-email-logs` and `get-email-log-message`, and for domains it is `list-sending-domains` and `get-sending-domain`. The verbs differ between groups, so the exact names matter: a single sandbox message uses "show," while a single log message and a single domain use "get."